# Design note: caching fields for a multi-user MCP server

**Context.** A Model Context Protocol (MCP) server offers the same tools and prompts to everyone, while its `resources/read` results depend on the authenticated user. This note applies proposal SEP-2549 (created 2026-04-09, Final), which documents the accepted design; the current specification takes precedence where it differs.

**Decision 1: `ttlMs` goes on all five result types.** The time-to-live field, in milliseconds, is mandatory. Servers MUST provide it on results of `tools/list`, `prompts/list`, `resources/list`, `resources/read`, and `resources/templates/list`.

**Decision 2: shared lists are `"public"`.** The tool and prompt lists contain no user-specific data, which is the case `cacheScope: "public"` is meant for (resource template lists identical for all users qualify too). Any client, shared gateway, or caching proxy MAY then store them and serve them to any user.

**Decision 3: reads are `"private"`.** With `cacheScope: "private"`, only the requesting user's client MAY cache the result, and shared caches such as multi-tenant API gateways MUST NOT give it to a different user. The same value would fit a list filtered per user.

**Decision 4: advertise `listChanged: true` as well.** Both arrangements are allowed. A server MAY supply `ttlMs` alone, leaving clients to depend wholly on the TTL. It MAY instead combine the two, so that the TTL prevents needless refetches between notifications and each notification invalidates a cache immediately. This server combines them.

**Consequence.** Because a TTL only estimates freshness and guarantees nothing, the server MAY change its tool list before a TTL it issued has run out. Having advertised `listChanged`, it SHOULD then send the matching notification, `notifications/tools/list_changed`.